**Q: I assumed my application code picks the moment an MCP tool runs and then uses the result for its own purposes. Is that right?**

No. In the Model Context Protocol (MCP), tools are the model-controlled primitive. A tool is a function that Claude can call, and the decision about when to call it belongs entirely to Claude. The results go to Claude as well, which uses them directly to get the task done.

The pattern you are describing, where application code chooses when to fetch data and what to do with it, matches a different MCP primitive called a resource. The third primitive, the prompt, is triggered by the user. Of the three, the tool is the one that Claude controls.